A row's description on the **Recently blocked** tab, found in Claude Code's `/permissions` dialog in the terminal, was written by Claude or by the tool. It is therefore not the thing to judge when deciding whether to approve an action that the auto mode classifier blocked. Highlight the row and go by the command or input shown below the list. Screen reader mode arranges things differently: every command and input appears before the list.